An authorization server that sits behind a compromised Claude Enterprise MCP tunnel is treated like each other server that the tunnel routes to. To work out what needs changing, go through those servers one by one and identify what each of them issued. The OAuth tokens and secrets found this way are the ones to rotate as part of the compromise response.